A biostatistician named Wei asked an AI for an analysis last month and got back a confident number with no way to see how it was reached. She reran everything by hand, which cancelled out the time saved. Asking for answers that can be checked, with the code, assumptions and sources shown, is one of the three abilities taught in AI Fluency for Scientists, a beta course on Claude Academy for working scientists in the life sciences. The other two are getting help analyzing sensitive data without sharing that data, and handing off a whole workflow and then testing whether the result can be trusted. For Wei, the checkable-answer ability addresses her problem directly, because she could inspect the code and assumptions instead of redoing the work.